**Q: What's in the workbook that tres-export-3rd-party-contacts produces?**

The XLSX file from this TRES Finance plugin skill has two tabs.

"Contacts" is the import-ready sheet and matches the TRES contacts template. Its columns are Contact Name, Contact Address and Contact Tag. The address comes filled in, the name and tag are left blank, and you complete them before importing the sheet back into TRES.

"Address details" holds enrichment data for the same addresses: network, transaction counts and fiat volumes. It is there to help you work out who each address belongs to, so you can consult it while you fill in names on the Contacts tab.